Priyanka runs platform engineering at a logistics company. One of her teams is retiring its staging workspace, and she wants the automated build identity to stop working there. She considered deleting the whole trust rule, but she only needs it switched off in that one place.

The Claude API has an endpoint for this, Remove Federation Rule Workspace. It disables a workload identity federation rule for a single workspace, named in the URL:

```
DELETE /v1/organizations/federation_rules/{federation_rule_id}/workspaces/{workspace_id}
```

She fills in the rule's ID and the staging workspace's ID, then sends the request with an OAuth access token that carries the `org:admin` scope, since Admin API keys are not accepted. OAuth tokens can manage rules whose `oauth_scope` is `workspace:developer` or `workspace:inference`; a rule with a different scope may need a Console session.